`build-zoom-rest-api-app`, the Zoom REST API skill in the Zoom plugin for Claude, begins troubleshooting with the preflight checks in its 5-Minute Runbook (`RUNBOOK.md`). It then routes by symptom:

- 401 Unauthorized goes to Authentication Flows, with token expiry and scopes as the things to check.
- 429 Too Many Requests goes to Rate Limiting Strategy.
- Token or scope failures go to the Token + Scope Playbook.
- Webhooks not arriving go to the Webhook Server example.